**Validate External Key (Claude API)**

Validate External Key is a Claude API endpoint with the method and path `POST /v1/organizations/external_keys/{external_key_id}/validate`. Its job is to validate an external key config against the customer's KMS (key management service). The `{external_key_id}` segment of the path holds the ID of the External Key whose config is being checked.

```
POST /v1/organizations/external_keys/{external_key_id}/validate
```